A tenant-screening portal lets Claude start a reference check that takes a long while, and keeps the landlord chatting in the meantime. In testing, the loop quit as soon as Claude finished speaking, and the finished check was never delivered.

The portal uses async tools on the Claude API: a slow tool call is answered right away with `status: "running"`, and the real result is sent later. The SDK tool runner (beta) does not support async tools, so the loop must be written by hand, and its exit rule differs from an ordinary tool loop. It does not stop at `stop_reason: "end_turn"` while a call is still running, because it still has to send that call's result.

The fix is to track running calls. At `end_turn`, if the reference check is outstanding, keep the loop alive and send its result when it arrives.